When a timeline is meant to show what a document production contains, two extra inputs help orient the work. One is eDiscovery platform metadata, read by custodian and date range, provided a connector exists for Everlaw, Relativity, DISCO or Aurora. The other is a Bates-range manifest or production index, used only if the user points to one. These are the additional items loaded by `--documents` mode, the production-focused setting of the `/chronology` skill in the litigation-legal plugin of Anthropic's claude-for-legal GitHub repository.